**Q: I tweaked my agent to fix one bad result, and now I'm nervous I broke something else. It runs on a schedule, too. What does launch-your-agent suggest?**

Run its regression check. After any agent update (v2, v3…), the launch-your-agent skill for Claude Managed Agents re-runs the golden set, meaning your real past cases with known-good results, against the new version. It then diffs the grader's verdicts. This is what catches "fixed one case, broke another".

Since your agent is on a scheduled deployment, the same re-run is the pre-flight check: do it before changing the deployed agent version.